Within about two weeks in late 2024, Claude API developers gained two model options. One was an upgrade of an existing model, described by Anthropic at the time as its most intelligent yet: Claude Sonnet 3.5, on October 22, 2024. The other handled only text when it arrived on November 4, 2024, and that model was Claude Haiku 3.5.